**Looking up connectors by keyword**

To learn which connectors the MCP directory offers during plugin customization, a list of search terms is sent in this shape:

```json
{ "keywords": ["array", "of", "search", "terms"] }
```

At most 10 results come back from one call. The tool that accepts this input is `search_mcp_registry`, as documented by the cowork-plugin-customizer skill of Anthropic's cowork-plugin-management plugin in the GitHub repository anthropics/knowledge-work-plugins.